Assuming that the first content part of a Claude response on Amazon Bedrock is always text makes code fragile, particularly in conversations where tools are offered. A sturdier approach gathers text from wherever it appears among the parts, filtering on the presence of a "text" key and joining the matches. In Python, with `parts` as the list of response parts, that is a join over a list comprehension:

```python
"\n".join([p["text"] for p in parts if "text" in p])
```